An elevator maintenance company lets Claude call scheduling tools, and blocking bad calls can't pause even briefly. Its developer still needs a dry run for brand-new attachment rules.

Shadow mode in Claude Enterprise's Inference hooks would suspend all blocking, so the dry run belongs inside the AI security server that issues verdicts. He stays in the current **Mode**, turns on **Check files** (beta), and has the server return `allow` for every file frame, the message describing an upload, while logging the verdict it would have returned. Prompts and tool calls remain enforced. Once the logs look right, the server starts returning its real file verdicts. The approach has a price: failed file frames count toward the circuit breaker, and a trip stops prompt checks too, so buggy file-handling code can interrupt the enforcement he meant to keep.